**My platform team wants one admin login to run all our Terraform for Claude, both workspaces and agents. Is that how it's meant to work?**

No. On the Claude API, when one configuration manages both organization resources (such as workspaces) and Managed Agents resources, Anthropic's Terraform provider calls for two provider blocks, each holding only the access it needs. One block carries the organization-level profile. The other is the default block, the one without an alias, and any resource that lacks a `provider` line falls to it.

At a terminal, that default block picks up whichever `ant` profile is active, and that should be a workspace login:

```bash
ant profile activate default
# If no profile named default exists yet:
ant auth login --profile default
```